On Monday morning, Priya, an accountant, can't get into the Claude Max account she registered with her company email address. She assumes her account has been erased. Her company recently moved Claude to single sign-on (SSO), and she isn't one of the people added to its SSO application.

The likely cause is the setting "Require SSO for Claude." When it's enabled, users with existing Free, Pro, Team, Max or Ultra accounts on the verified company domain who aren't added to the SSO application can't access those accounts. Priya's account has not been deleted. It is inaccessible because she has no way to log in via SSO. Users who are added to the SSO application keep access to their existing accounts, and when the requirement is off, people in Priya's position can sign in with "Continue with email."